**Q: Writing the on-call runbook for our Linked billing service. What should it say when Anthropic answers 503 on the user profile calls?**

Give it two entries, because the two calls in this Claude Platform OAuth beta feature differ.

For the status check, `GET /v1/user_profiles/{id}`, retry with backoff.

For `POST /v1/user_profiles/{id}/unlink`, a `503` means that only some connections may have ended. Send a revocation request (on `auth.claude.com`, with your app's client authentication) for each `connection_id` stored before the failed request. That works at any time, ends what's left, and leaves alone any connection the customer made since.

Repeating the unlink with backoff works within a day of the first request, but it also ends a newer connection. After a day, a repeat can return `200` with an empty list without revoking what's left, so OAuth tokens or billing access can survive.